The Rivet SDK environment variables reference is a file in the Rivet SDK skill of the partner-built Zoom plugin for Claude, kept in the anthropics/knowledge-work-plugins GitHub repository. It defines standardized `.env` keys for Rivet-based Zoom integrations. Every key begins with the prefix `RIVET_`, and the keys fall into two groups: core keys, which cover credentials, secrets and OAuth settings, and port keys, which give the ports that modules use. One key from each group looks like this:

```env
RIVET_CLIENT_ID="..."
RIVET_CHATBOT_PORT=4001
```